To see how an investment fund might be classified under SFDR 2.0, the framework that the European Commission has proposed, a Claude user can run the assessment directly from Claude. The tool for this job is a plugin that simulates fund classifications under the proposal. It appears in the Claude marketplace under the name Clarity AI, and its listing carries an "Add to Claude" option.